**`evaluate_rule(rule, fields, context=None)`**

`evaluate_rule` is the Python function that judges a single rule in the engine of the Claude Cookbook guide "Content policy enforcement with Claude". A false `scope` gives the outcome `out_of_scope`. Otherwise the outcome follows `when`, the violation condition: `fired` if true, `clear` if false, `unknown` if undetermined. When the scope itself can't be confirmed, only a definite pass is safe, so the rule is `clear` if `when` is false and `unknown` in every other case.

```python
w = _eval(rule["when"], fields, rr.trace)
if rr.scope_result is None:
    rr.outcome = "clear" if w is False else "unknown"
else:
    rr.outcome = "fired" if w is True else "clear" if w is False else "unknown"
```